**The 3-step pattern in the zoom-meeting-sdk-windows skill**

The zoom-meeting-sdk-windows skill, part of the partner-built Zoom plugin in Anthropic's knowledge-work-plugins GitHub repository, teaches one universal pattern for the Zoom Windows Meeting SDK:

1. Get the controller (singleton pattern).
2. Implement an event listener (observer pattern).
3. Register and use.

According to the skill, a developer who understands these three steps can implement any of the SDK's 35+ features just by reading the SDK headers. Its stated reason is that the SDK's architecture is consistent and every feature works the same way.